Developers adopting Claude Code need somewhere to trade best practices, troubleshoot and talk more broadly, and they need a way to authenticate to third-party tools such as AWS and GCP. For the first need, Anthropic recommends a dedicated channel in Slack or Teams. For the second, it recommends wrapper scripts that handle the authentication. Both jobs fall to the rollout's pilot developers in Anthropic's guide "Scaling agentic coding across your organization."